At most twenty spend limits come back per page by default when an organization lists them with the beta Claude API endpoint `GET /v1/organizations/spend_limits`. The limits sit in the response's `data` array, beside a `next_page` field that is either a string or null. To continue through the list, pass that string, an opaque cursor, in the `page` query parameter. To change the maximum page size to any number between 1 and 1000, set the `limit` query parameter. Both parameters are optional, while the header `anthropic-beta: spend-limit-reads-2026-09-26` is required.